"Accept Offer" is the button that a user clicks while subscribing to a Voyage AI model package on AWS Marketplace. The Claude Cookbooks embeddings guide places it after two earlier actions: selecting the model to deploy on the model package listing page, and clicking "Continue to subscribe". On the "Subscribe to this software" page, the user should carefully review the details and click "Accept Offer" if both they and their organization agree with the standard End-User License Agreement (EULA), pricing and support terms.